**Q: Maintaining onboarding notes for both Mac and Windows devs. Where do the two versions of Claude's MCP tunnels quickstart differ when creating files?**

Three differences matter in the quickstart for MCP tunnels (research preview on Claude Platform).

File writing comes first. macOS/Linux uses `cat` heredocs, while Windows PowerShell pipes here-strings to `Set-Content -NoNewline -Encoding ascii` for files such as `data/tls.ext` and `hello_server.py`:

```powershell
@"
subjectAltName = DNS:$env:TUNNEL_DOMAIN,DNS:*.$env:TUNNEL_DOMAIN
authorityKeyIdentifier = keyid,issuer
extendedKeyUsage = serverAuth
"@ | Set-Content -NoNewline -Encoding ascii -Path data/tls.ext
```

Second, the certificate signing request is saved at `/tmp/server.csr` on macOS/Linux and at `data/server.csr` on Windows. Third, the macOS/Linux certificate step finishes with `chmod 644 data/tls.key`, and the PowerShell version has no such command.